**Value-less updates: `conversation_preferences`, `cowork_global_instructions`, `claude_code_pr_steward_instructions`**

`conversation_preferences`, `cowork_global_instructions` and `claude_code_pr_steward_instructions` are entry types in the `updates` array of a `claude_user_settings_updated` activity from the Claude Compliance API (`GET /v1/compliance/activities`). They record, respectively, that the user's conversation preferences, Cowork global instructions or own PR Steward instructions were updated. The values are omitted, so each entry carries only a `type` and has no `previous_value` or `current_value`.

```json
{ "type": "cowork_global_instructions" }
```